**Code review: client secret handling in a Sign in with Claude back end**

The change under review belongs to a confidential client, an OAuth app whose back end authenticates itself, for signing in with Claude (beta). The team moved from a signed JWT to a client secret. Only the credential portions of the request are shown, with placeholders.

Submitted version:

```
Authorization: Basic <client ID and secret>

Request body fields:
client_assertion_type=<value>
client_assertion=<JWT>
```

**Comment 1: remove the Basic header.** HTTP Basic authentication isn't supported for signing in with Claude. The secret travels in the request body.

**Comment 2: replace the assertion fields.** The `client_secret` field takes the place of both `client_assertion_type` and `client_assertion`. Those two fields belong to the other method, in which an identity provider issues a short-lived JWT, the client assertion, to your back end.

Corrected credential portion:

```
Request body fields:
client_secret=<secret loaded on the back end>
```

**Comment 3: take the secret out of the repository.** The patch also commits the secret in a constants file. A client secret stays on your back end and out of source code. It is generated with **Create client secret** on the app's **Client authentication** tab in the Claude Console, and the Console shows it a single time, so whoever creates it must copy it then.

**Comment 4: the client ID needs no such care.** The author asked whether the client ID must be hidden too. It is a public value, and you can read it on the app's page in the Console. Only the secret is confidential.